Finding Git LFS pointer files where real files should be, in a worktree Claude Code just created, points to where the LFS filter is configured. Running `git lfs pull` in that worktree brings in the real files. The problem appears when the filter sits in the repository's `.git/config`, and a filter in the global git config, which a plain `git lfs install` sets up, doesn't cause it. The repository-level filter comes from `git lfs install --local`.